**Using cross-account credentials for Amazon Bedrock in Claude Code**

Some Amazon Bedrock accounts require cross-account credentials that are not the ones the AWS default credential provider chain resolves. In that situation the default chain's credentials can be valid and still be the wrong ones. Claude Code handles this with a command that it runs when a session starts and every time credentials reload, whether or not the default chain's credentials have expired. You configure the command in the Claude Code settings file as `awsCredentialExport`.